At a market-research firm, an agent runs its code inside the firm's own network, behind a firewall that blocks nearly all outbound traffic. A developer is puzzled to see the agent still quoting fresh web pages from sites the firewall denies.

The explanation lies in where the web tools execute. In Claude Managed Agents, `web_search` and `web_fetch` run on Anthropic's servers whether the environment is `cloud` or `self_hosted`. A self-hosted environment moves bash, file operations and code into your container, but these two tools never pass through your VPC or firewall, so network rules there cannot govern them.

The agent toolset, where the agent's tools are configured, offers two ways to limit them. The developer can turn the two tools off, or restrict each one with `allowed_domains` or `blocked_domains`. For this firm, setting `allowed_domains` on both `web_search` and `web_fetch` confines research to the chosen sites.